**Device and entry problems that stop plugin sign-in**

If `disableDeepLinkRegistration` is `true`, or `claude://` links don't open the app, a user of Claude Desktop on 3P (third-party) has a device-side obstacle to signing in to a plugin's remote MCP server. The server's `.mcp.json` entry is the other place to look: it should be valid and free of `oauth.clientId`. These are the items to review when the user sees "Claude can't sign you in to `<server-name>` through this plugin."